**Testing a Claude Tag Google Cloud connection**

*Q: Quickest way to check that our Google Cloud identity connection in Claude Tag works?*

Run a connectivity check. In a Slack channel where the connection applies, start a new thread and send this prompt, replacing `example-reports` with a bucket the identity can read:

```text
@Claude Connectivity check for this channel's Google Cloud connection. Please run exactly:

curl -sS -o /tmp/resp.txt -w '%{http_code}' https://storage.googleapis.com/storage/v1/b/example-reports

and tell me the HTTP status code it prints, then paste the contents of /tmp/resp.txt.
```

The request reads the bucket's metadata, so two things must be in place first. The identity needs the `storage.buckets.get` permission on that bucket, and `storage.googleapis.com` must be listed under the connection's **Allowed hosts**. A direct message with `@Claude` won't work for this test.